**Which credential does a Python always-on worker for self-hosted Claude Managed Agents use, and where does it get passed?**

It authenticates with the environment key, which goes in two places: as `auth_token` on `AsyncAnthropic` and as `environment_key` on `EnvironmentWorker`. This minimal Python version for the Managed Agents beta reads the key and the environment ID from environment variables:

```python
import asyncio
import os
from anthropic import AsyncAnthropic
from anthropic.lib.environments import EnvironmentWorker


async def main() -> None:
    environment_key = os.environ["ANTHROPIC_ENVIRONMENT_KEY"]
    environment_id = os.environ["ANTHROPIC_ENVIRONMENT_ID"]
    async with AsyncAnthropic(auth_token=environment_key) as client:
        worker = EnvironmentWorker(
            client,
            environment_id=environment_id,
            environment_key=environment_key,
            workdir="/workspace",
        )
        task = asyncio.create_task(worker.run())
        await task


asyncio.run(main())
```

Create `/workspace` before starting. Running the worker as a task lets you cancel it at shutdown, so that it can stop its in-flight work item and upload changed memory files.